A senior counsel mostly believes what her team's review software reports, but she wants evidence on each batch before she relies on it. Reading every result would take too long.

That middle position is the "spot-check X%" trust level in the ai-tool-handoff skill of Anthropic's corporate-legal plugin. When Luminance, Kira or a similar tool returns results, a random X% of the flagged documents is sampled. For each sampled document, the actual clause is read and compared with the tool's extraction. If the error rate is low, the batch is accepted. If errors are found, the sample is widened. The percentage comes from `~/.claude/plugins/config/claude-for-legal/corporate-legal/CLAUDE.md`, and the skill keeps to it: a file that says spot-check 10% means checking 10%, not 100%.